A property-management company has decided to use Claude Platform on AWS to sort tenants' maintenance requests. Its Go engineer started from the Bedrock package because the name sounded right, then found no guidance on where the workspace ID belongs.

Claude Platform on AWS has its own package in the Anthropic Go SDK, separate from `bedrock`, and it is available in beta. The engineer imports it as `anthropicaws` and builds a client from a context and an `anthropicaws.ClientConfig` value.

```go
import anthropicaws "github.com/anthropics/anthropic-sdk-go/v2/aws"
```

```go
cfg := anthropicaws.ClientConfig{WorkspaceID: workspaceID}
```

With `workspaceID` holding the company's workspace ID, the client comes from the call `anthropicaws.NewClient(ctx, cfg)`. The ID can live outside the code too: setting the `ANTHROPIC_AWS_WORKSPACE_ID` environment variable is the alternative to filling in `WorkspaceID` on the config.